**Device classes in the Zoom Video SDK for Windows**

`IZoomVideoSDKCameraDevice`, `IZoomVideoSDKMicDevice`, `IZoomVideoSDKSpeakerDevice` and `IVirtualBackgroundItem` make up the "Devices" group in a Zoom Video SDK Windows API reference. That reference ships inside the partner-built Zoom plugin for Claude, in Anthropic's knowledge-work-plugins GitHub repository. The first class stands for a camera, the second for a microphone and the third for a speaker. The fourth is a virtual background item, and it is the only one of the four whose name lacks the `IZoomVideoSDK` prefix.